# The architecture of the clinical-trial-protocol-skill

Anthropic's GitHub repository anthropics/healthcare contains the clinical-trial-protocol-skill, defined in `plugins/healthcare/skills/clinical-trial-protocol/SKILL.md`. It generates clinical trial protocols for medical devices or drugs, and it calls its design a "modular, waypoint-based architecture." Each adjective refers to a directory.

"Modular" refers to `references/`, where every step of the workflow is an independent subskill in its own file: `00-initialize-intervention.md`, `01-research-protocols.md`, `02-protocol-foundation.md`, `03-protocol-intervention.md`, `04-protocol-operations.md` and `05-generate-document.md`, the last of which handles NIH protocol generation. The skill instructs Claude not to read these files ahead of time. A subskill is loaded only when its step executes, on the reasoning that pre-reading all of them wastes context and memory.

"Waypoint-based" refers to `waypoints/`, where all analysis data is saved as JSON or markdown files. Among the JSON waypoints, `intervention_metadata.json` holds the intervention's information, status and initial context, and `01_clinical_research_summary.json` holds similar trials, FDA guidance and recommendations. Protocol metadata goes into `02_protocol_metadata.json`, and the statistical sample size calculation goes into `02_sample_size_calculation.json`. The workflow automatically handles resuming from waypoints that already exist.

How many of the modules run depends on the mode. Work begins with an intervention idea, meaning a device or a drug. Research Only Mode covers Steps 0-1, and Full Protocol Mode covers Steps 0-5.

The skill's README limits what the output may be taken for. It states that the protocols are preliminary and do not constitute official FDA or IRB determination or approval. It also states that they do not substitute for professional biostatistician review, FDA Pre-Submission meetings or legal review.